Over $90 million in benefits had come from 47 large-scale generative AI solutions at the time the figure was reported, alongside more than 500,000 hours saved at a rate of 40 minutes per AI interaction. The company behind these cumulative numbers is TELUS, headquartered in Canada, and they were published in the customer story Anthropic wrote about TELUS's use of Claude.